Paying for a cache write on every Claude API call while never seeing a cache read can mean the breakpoint sits on varying content. In a prompt with five static system blocks followed by a sixth containing a timestamp plus the user's message, marking the sixth stores a hash that the next timestamp will not match. Blocks 1 through 5 hold no entries to fall back on, because writes happen only at breakpoints. Later requests do read the shared prefix once `cache_control` is on block 5, the last unchanging block.